A request body assembled from a stdin document and several flags may not be what its author imagined, since the `ant` CLI for the Claude API merges the two and lets flags take precedence. Seeing what actually left the machine, and what the API answered, settles the matter. The exact request and the exact response, each with headers and body, appear on stderr with API keys redacted once the command is run with `--debug`.

```bash
ant --debug beta:agents create --name "Research Agent" < body.json
```